In the Claude API, "extended thinking" names the setting in which a request gives Claude a fixed thinking budget. The request sets `thinking.type` to `"enabled"` and states the budget in `budget_tokens`. It is a deprecated setting meant for earlier models: Claude Opus 4.6 and Claude Sonnet 4.6 still accept it, while Claude 4.7 and later models return a 400 error. The newer alternative, adaptive thinking, sets depth with `output_config.effort` instead. A 10,000-token budget in the Python SDK is written as an argument to `client.messages.create`:

```python
thinking={"type": "enabled", "budget_tokens": 10000}
```